**Activating a Claude for M365 add-in on Mac and Windows**

The Claude for M365 add-ins (Claude for Excel, PowerPoint, Word, and Outlook) are installed from Microsoft AppSource and then activated inside each Microsoft 365 app. The menu path depends on the operating system. On Mac, go to Tools, then Add-ins. On Windows, go to Home, then Add-ins. Each add-in has to be activated at least once before cross-app features, where Claude reads from one app and makes changes in another, can be used.